**`terraform destroy` on five Anthropic organization resources**

`terraform destroy` doesn't always delete in the Anthropic Terraform provider. These are its effects on five organization resources:

| Resource | Result |
| --- | --- |
| `anthropic_workspace` | Permanently archived, together with its Developer API keys |
| `anthropic_service_account` | Permanently archived, together with its service account keys |
| `anthropic_federation_issuer` | Permanently archived |
| `anthropic_federation_rule` | Permanently archived |
| `anthropic_telemetry_destination` | Deleted |

Some of the provider's resources have deletion protection, enabled by default. While it is enabled on a resource, destroy ends in an error and the listed result doesn't happen.